**Fewer documents and an ordered ranking: which metric each helped**

Having Claude rerank search results changes two things: the answering model sees fewer documents, and the documents arrive sorted by relevance. In a recorded run where Claude 3 Haiku generated answers and Claude 3.5 Sonnet served as judge, the smaller document set was credited with better precision. The ordered ranking was named as the likely, not certain, cause of a higher Mean Reciprocal Rank (MRR). These explanations were given in the Claude Cookbook guide on retrieval augmented generation, published July 2, 2024.